Chemists at a materials lab call the same procedure by trade names, abbreviations and in-house nicknames. The developer of their assistant keeps a synonym table for this and wants the application itself to decide which of 400 functions match a request.

Claude Platform leaves room for that. The tool search tool runs server-side, but a developer can implement a custom client-side tool search instead.

The choice is about who performs the lookup. With the server-side option, the `tools` list includes `tool_search_tool_regex_20251119` (regex patterns) or `tool_search_tool_bm25_20251119` (natural language queries), and the API runs the search over tool names, descriptions, argument names and argument descriptions. Those variants are available on Claude 4.5 and later models. With a client-side implementation, the search is the developer's own code, so the lab's synonym table can drive the matching.